Enforcement fields can be missing from Claude Platform user profile responses even when your code sets no beta header. Certain SDK and CLI releases insert a user profiles beta automatically through the beta namespace, for example Python's `client.beta.user_profiles` or the CLI's `ant beta:user-profiles`. To see `enforcement_status` and `enforcement_actions`, switch to the non-beta form: `client.user_profiles` in Python, `client.userProfiles` in TypeScript, `client.UserProfiles` in C# and Go, `client.userProfiles()` in Java, `$client->userProfiles` in PHP, `client.user_profiles()` in Rust, or `ant user-profiles` in the CLI.